A bakery owner has been planning a rebrand with Claude for an hour. She now has a clear idea of the logo she wants, but she cannot draw it herself and needs someone who can. She would like to look for that person without leaving the chat where all her ideas are written down.

Fiverr's MCP fits this need. It is listed in the Claude marketplace on claude.com under the name Fiverr, with the tagline "Find and hire freelancers". According to Fiverr's listing, the MCP helps users find and hire freelancers for any project, directly from the conversation. The owner opens the Fiverr listing and selects "Add to Claude". She can then look for a logo designer in the conversation, check candidates' ratings and browse their pricing. Payment and project checkout take place on fiverr.com, not inside the MCP.